**Local conversation storage in Claude Cowork**

Local conversation storage is how Claude Cowork keeps history for local sessions, meaning sessions where Claude's work runs on the user's own computer. The conversation history is stored on that computer. Anthropic's standard data retention policies do not apply to it, and admins have no central way to manage or delete it. Claude Enterprise admins can retrieve the content through the Compliance API, though deletion endpoints for local sessions aren't available yet.